**Unassigning or auto-assigning a Jira Cloud issue**

To leave a Jira Cloud issue with no assignee, send `{"accountId":null}`. Automatic assignment is requested with `{"accountId":"-1"}`, where `-1` is a quoted string. Handing the issue to a particular person takes that user's identifier, as in `{"accountId":"..."}`. The `jira-api` skill of Anthropic's Jira plugin, in the GitHub repository anthropics/claude-tag-plugins, shows that a single REST endpoint handles all three cases: `PUT /rest/api/3/issue/{keyOrId}/assignee`.